# Design note: an LLM gateway behind Claude Desktop 3P

**Context.** An organization manages Claude Desktop 3P with the Enterprise Admin Console, which Anthropic hosts, and uses an LLM gateway as its inference provider. This note records how users authenticate to that gateway and where their tokens travel.

**Where the settings live.** The **Connection** page, under **Organization settings > Desktop 3P**, holds the inference provider, authentication, request headers, models, cost-estimate rates, and **Desktop sign-in**. Gateway authentication is separate from the user's Claude sign-in.

**Credential kind.** **Interactive sign-in** is recommended for both gateway types, and it avoids a shared credential that someone would have to distribute and rotate. The types differ in one field:

| Who signs the user in | **Gateway SSO IdP (OIDC)** |
| - | - |
| The organization's identity provider | Issuer URL and client ID |
| The gateway itself, such as a Claude apps gateway | Left empty |

**Request path.** When the identity provider signs users in, Claude Desktop attaches the user's token to every request that it sends to the gateway. Validating that token is the gateway's job.

**Token storage.** Claude Desktop keeps tokens from these sign-ins only on the user's device. One condition widens their reach: when an administrator allows SSH hosts, the app can pass the token in use to those hosts. A decision to allow SSH hosts is therefore also a decision about which machines can receive a user's gateway token.